**Funny bit of history: two people on our team each added a routing header under `inference.headers`, one as `x_route_tag` and the other as `x-route-tag`, and nobody ever cleaned up. We're taking self-hosted Claude Managed Agents from 0.18.0 to 0.20.0 next week. Can both stay?**

Keep only one of them. Release 0.20.0 reads an underscore in an `inference.headers` name as a hyphen, so `x_route_tag` becomes `x-route-tag` and the server sees the same name twice. With a repeated name, the server doesn't start.

Decide which entry has the value you want and delete the other in the new release's settings. While you're there, look for any other pair that differs only by `_` and `-`, and for names that convert into a reserved header, as `x_api_key` does with `x-api-key`.